The `retry-after` response header gives the number of seconds to wait after a Claude API request is rate limited. In the Anthropic Python SDK it is read from `e.response.headers` inside an `except anthropic.RateLimitError` block. Passing `"60"` as the second argument to `get` supplies a 60-second fallback for a response without the header, and `int()` converts the value to a number.

```python
try:
    response = client.messages.create(...)
except anthropic.RateLimitError as e:
    retry_after = int(e.response.headers.get("retry-after", "60"))
    print(f"Rate limited. Retry after {retry_after}s.")
```